Priya runs engineering for a small tutoring company. Its app is written in React Native for both iPhones and Android phones, and she wants students to attend Zoom lessons without leaving it. She is looking for guidance that Claude can draw on while her team builds this.

The `zoom-meeting-sdk-react-native` skill addresses this case. It belongs to the partner-built Zoom plugin in Anthropic's GitHub repository anthropics/knowledge-work-plugins, at this path:

```
partner-built/zoom-plugin/skills/meeting-sdk/react-native/SKILL.md
```

Its description says to use it when embedding Zoom meetings in React Native iOS/Android apps with the package `@zoom/meetingsdk-react-native`. It covers JWT auth, join/start flows, platform setup and native bridge troubleshooting. To get it, Priya installs the Zoom plugin directory as a local Claude plugin, whose manifest is `.claude-plugin/plugin.json`.